A developer at a coworking space has a booking assistant that makes one fixed call to reserve a room. Members now want it to check availability, book several slots and recover when a booking is rejected, and she wants a path from her script to that agent.

Anthropic's "Build a tool-using agent" tutorial for the Claude API covers this progression. It builds a calendar-management agent in five stages called rings, each a complete program that runs standalone and adds exactly one concept. The first ring has one tool, `create_calendar_event`, and a single hardcoded call. Later rings produce a production-shaped agent that handles multiple tools, parallel tool calls and errors with a hand-written loop. The last ring replaces that loop with the tool runner, an SDK helper that runs the loop itself, reached in Python through the beta method `client.beta.messages.tool_runner()`.